**What a host needs from a server to show an MCP App**

For a host to display an interactive UI when a Model Context Protocol tool is called, it must learn which resource holds the UI and be able to fetch that resource's HTML. The first need is met by a tool registered with the `_meta.ui.resourceUri` field. The second is met by a resource handler that returns the bundled HTML. Registering those two things is what an MCP App server must do.

```typescript
const resourceUri = "ui://get-time/mcp-app.html";
// in the tool definition:
// _meta: { ui: { resourceUri } }
```